**Moving the pointer to an element or a coordinate in browser use**

Placing the pointer over an element known by a reference such as `ref_2`, without clicking it, requires a member that accepts element references. In the Claude API's browser use toolset (`browser_toolset_20260801`), that member is `hover`, because its `target` is the general `Target` shape covering both coordinates and referenced elements. When the destination is a coordinate, there is a second option, `mouse_move`. Its `target` is limited to a `CoordinateTarget`, so an element reference is not a valid input for it.